**What's the smallest eval that would let me justify lowering effort or changing models on the Claude API, and what will it cost?**

Start with about 20-30 real requests, pulled from production logs or written by you, and freeze them so every configuration gets the identical set. Then write a runner script that takes one configuration, sends the frozen inputs through it, saves each output along with `response.usage`, and reports pass rate and cost per task. One invocation covers one configuration, and a sweep simply loops over configurations. Estimate the spend as inputs × configs × baseline cost per task, and get approval before running. This size supports keeping or reverting individual changes; final production cutover calls for around fifty cases and at least five trials per configuration.